**OpenTelemetry export and the proxy**

OpenTelemetry export from Claude Desktop on 3P to your organization's collector follows two proxy rules. The app's own events use the app proxy, which is the proxy from `egressProxyUrl` or `egressProxyPacUrl` if either is set and otherwise the one from the OS proxy settings. Claude Code metrics and logs use the same single proxy as inference requests.